Tomás is listing the network ports that his team's developer tools open. He knows that something keeps his MCP server connections alive between terminal commands, yet he finds no listening port for it on his Linux laptop.

There is none to find. In the MCP Inspector v2, the `mcpdo` command hands connections to a background daemon called `mcpdod`, and commands talk to it through inter-process communication (IPC). On macOS and Linux the IPC endpoint is a Unix socket, `mcpdod.sock`, stored with mode `0600` in the daemon directory (default `~/.mcp-inspector`). With no TCP port, nothing off the machine can reach the daemon.

The socket file exists only on Unix. On Windows the daemon uses a named pipe, `\\.\pipe\mcp-conn-<hash>`. A socket path longer than about 104 bytes on macOS or 108 on Linux is refused up front.